**Three homes for the same idea**

The team behind a library catalog assistant likes the idea of Claude writing one script that searches many branch collections, and asks whether that script has to run on Anthropic's systems.

It does not. Programmatic tool calling, where Claude calls tools from code instead of one model turn per call, is a generalizable pattern with three implementation approaches:

- **Client-side direct execution:** the application runs Claude's code locally, without a sandbox.
- **Self-managed sandboxed execution:** the code runs in a restricted container that the developer operates.
- **Anthropic-managed execution:** Anthropic runs the container, the code and the secure tool call communication.

The first two live on the developer's own infrastructure. The third is the Claude Platform feature, which needs the code execution tool at version `code_execution_20260120` or later and a supported model such as Claude Opus 4.8.